Telling the Zoom Video SDK UI Toolkit which token, session name, user name, passcode and features to use takes one object with five fields. The Next.js/React example in the Zoom plugin's `ui-toolkit/web` skill fills `videoSDKJWT`, `sessionName` and `userName` from the component's props, uses an empty string for `sessionPasscode`, and lists six entries in `features`. This object is the `config` that `joinSession` receives.

```typescript
const config: any = {
  videoSDKJWT: jwt,
  sessionName: sessionName,
  userName: userName,
  sessionPasscode: '',
  features: ['video', 'audio', 'share', 'chat', 'users', 'settings'],
};

uitoolkit.joinSession(containerRef.current, config);
```